# Sharing an Anthropic profile with a teammate on Windows

A developer on macOS has a working profile named `team-dev` and wants a colleague on Windows to use the same settings. A profile is a named configuration that the Claude SDK and the `ant` CLI both read, and it is stored as two files with different sensitivity.

**1. Send only the config file.** On macOS and Linux the configuration directory defaults to `~/.config/anthropic`. The file to share is `configs/team-dev.json`. It holds `version`, the `authentication` block, `organization_id`, `workspace_id`, and `base_url`. It is non-secret, so it can also be committed to a repository or built into an image.

**2. Keep the credentials file private.** `credentials/team-dev.json` contains the cached `access_token`, its `expires_at`, and, for interactive sign-in, a `refresh_token`. This file is secret, and the SDK writes it with mode `0600`.

**3. Place the config on the Windows machine.** The default directory there is `%APPDATA%\Anthropic`, so the file belongs in its `configs` subdirectory. If the colleague has set `ANTHROPIC_CONFIG_DIR`, that directory takes priority over the default and the file goes there instead.

**4. Make the profile active.**

```
ant profile activate team-dev
```

The command writes the one-line `active_config` file in the configuration directory. `ant auth login` writes the same file when it names a profile or when the file doesn't exist yet.

**5. Check for an override.** The active name resolves from `ANTHROPIC_PROFILE` first, then from `active_config`, and finally falls back to `default`. An `ANTHROPIC_PROFILE` value left over from earlier work therefore wins over the name that was just activated.